**Decision Guide: Which React Native Meeting SDK Scenario Fits?**

A team building a Zoom meeting experience in React Native can compare its plan with the four high-level scenarios in the Zoom plugin's React Native Meeting SDK reference. The plugin is partner-built, works with Claude, and is kept in Anthropic's knowledge-work-plugins repository on GitHub. The questions below map a project to a scenario.

**Is the app customer-facing, with users who attend meetings?** That is the mobile attendee app.

**Do operators need to start sessions from a mobile device?** That is the mobile host operations app.

**Does the app run on a restricted device with a limited meeting interface?** The kiosk-style controlled join flow applies. In this scenario the app runs in a constrained device mode, and the meeting controls available to the user are reduced through meeting flags and settings. Every session follows one fixed order, which the app itself enforces:

```
init -> join -> cleanup
```

The plugin calls this sequence deterministic, and it applies to each session, so cleanup is part of every run and the next session begins again at init.

**Are the users agents who take support calls?** The support/field workforce app is the match. Agents join support calls, and the share and chat controls are optional additions that they may use.

The last two scenarios treat meeting controls differently. A kiosk build takes controls away by configuration, while a workforce build can give agents sharing and chat on top of joining the call.